When its last active session ends, a runner in a Claude Code self-hosted environment (public beta for Team and Enterprise) exits straight away by default. It can instead stay alive for some seconds, polling the queue of the owner it is locked to, but doing so gives up per-session container isolation. The choice holds only before a shutdown signal or the runner's retire time, and after a first signal deferred by `--defer-shutdown-max-min` an empty runner leaves at once regardless. The control is `SELF_HOSTED_RUNNER_DRAIN_GRACE_MS` in milliseconds or `--drain-grace-sec <n>` in seconds, default `0`.

```bash
claude self-hosted-runner --environment-secret-file <path> --drain-grace-sec 30
```